**Where does /recap actually work in Claude Code? I'd like to script it, and I assumed anything non-interactive is blocked.**

Some scripted uses are fine. A `/recap` that you pass to `claude -p` counts as your own input, and so does one that your own Agent SDK application sends to a session it launched. Interactively, you can get the summary by running `/recap` yourself in the session's terminal, in the Desktop app, in the mobile app, at claude.ai/code, or over Remote Control. What doesn't work is a `/recap` relayed from a Slack, Teams, or project thread, or sent by a cloud scheduled task or another program; those get a notice and no summary. If a scheduled task or another program is sending `/recap`, take it out of that prompt.